A former supplier has threatened to sue a food company, though nothing has been filed. The company's commercial counsel logs the dispute as threatened and is surprised when his portfolio summary warns that no hold has gone out.

The warning is the hold gap rule of `/portfolio-status`, in the litigation-legal plugin of Anthropic's claude-for-legal repository. A legal hold is tied to the duty to preserve material for a dispute, and the rule looks for matters where none has been issued:

```
status in [threatened, active, discovery, trial, appeal] and legal_hold.issued == false
```

Threatened matters are in scope on purpose. According to the skill, the "preservation duty attaches at reasonable anticipation," so a filed complaint is not needed to trigger the flag. His matter appears under "Hold not issued on active litigation" for as long as it has one of those five statuses and `legal_hold.issued` stays false in the matter log.